A data analyst, Fatima, keeps her reporting scripts on a remote workstation and wants a shortcut that points Claude Desktop at the right directory there. Her first draft gives the directory as `reports/weekly`, the way she would type it in a shell.

A Claude Desktop SSH link (`claude://code/new`, v2.110.0 or later) opens the page for starting a new Claude Code session on an SSH host, and its optional `ssh_folder` parameter names a folder on the remote machine. The value must start with `/` or `~/`, or be `~` alone. Her draft fits none of these forms, while these do:

```text
claude://code/new?ssh_host=ws.example.com&ssh_folder=~/reports/weekly
claude://code/new?ssh_host=ws.example.com&ssh_folder=/srv/reports
claude://code/new?ssh_host=ws.example.com&ssh_folder=~
```

Before confirming the connection in Desktop, anyone opening such a link should check the host and folder.